# Self-Check Questions: Sessions in Claude Desktop v1.46388.1

Each question concerns Claude Desktop v1.46388.1, released on 2026-09-04.

**1. A developer reached the 5-hour usage limit in a Code session and sent another message. Did the message fail?**
No. The release introduced a queue, and the message waited above the composer (the message input area). The developer could change it, cancel it, or send it when ready.

**2. A Code session had been set to the Summary transcript view. Which view did it use after the update?**
Normal. Summary was taken out of the session's Transcript view menu, and sessions that had it selected opened in the Normal view.

**3. Where was the Edit button added, and for whom?**
It was added for third-party (3P) deployments, on the user's most recent message in Cowork and Chat sessions, to allow revising and resending. The release also repaired "Restart conversation from here", which had been doing nothing in Chat sessions.

**4. On a 3P deployment, a file tool in a Code session refused to read a file outside the session folder. Which new setting could explain it?**
`blockReadsOutsideWorkingDirectories`. With it, Code sessions could read only inside the session folder and the folders listed in `allowedWorkspaceFolders`.

**5. Did that setting affect shell commands too?**
Yes. Sandboxed shell commands lost access to the home directory under `blockReadsOutsideWorkingDirectories`, in addition to the refusals from file tools.